**Q: We reach Claude through Amazon Bedrock. Is managing existing Managed Agents sessions limited to the Claude API, and is it generally available yet?**

It isn't limited to the Claude API, and it isn't generally available. Session operations in Claude Managed Agents are in beta on four platforms: Amazon Bedrock, the Claude API, Claude Platform on AWS, and Claude Models on Google Cloud (Anthropic managed). The beta header for them is `managed-agents-2026-04-01`.

These operations act on a session that has already been created. There are five of them: retrieve a session, list sessions, update one, archive one, and delete one. Creating a session and sending it work is a separate step that comes first. In the Python SDK, calls such as `client.beta.sessions.retrieve(session.id)` sit in the beta namespace.